How much existing history does risk detection pick up when it starts on a self-hosted Claude Managed Agents server? It reviews sessions from the last 28 days, so one that ran three weeks earlier is inside the window. This happens a single time, before the daily routine of reviewing new and changed sessions begins, and it is known as the first check.